**`permission_mode` / `permissionMode`**

`permission_mode` (Python) or `permissionMode` (TypeScript) sets how much human oversight a Claude Agent SDK agent gets. Claude picks the tools to call based on the task, but the developer controls whether those calls are allowed to execute, and this option is part of that control. The mode isn't applied in isolation: the SDK evaluates the active mode together with your allow and deny rules, always in a fixed order.